Who uses a capability decides which Model Context Protocol (MCP) feature should carry it. When the model should call it, even if the operation has side effects, it is a tool. When a user invokes a message template by name, it is a prompt. Read-only data located at a URI, read by the client application and attached as context, is a resource.